Microsoft OneDrive, SharePoint and Google Drive are the three places from which files can be enrolled in a Rockhopper workspace, and enrollment is the condition for an AI assistant to work with a file through Rockhopper MCP. Users should not expect direct edits to spreadsheet contents from it: according to its listing in the Claude marketplace, cell data and formulas are not something Rockhopper changes directly.